A backend developer at a logistics firm submits shipment notes to Claude in bulk. He plans to store each job's identifier in a fixed-width column and to reject any value that fails a strict pattern he wrote himself.

That design is fragile. When the Message Batches API in the Claude API creates a batch through `POST /v1/messages/batches`, the returned object carries an `id` string that uniquely identifies the batch. In the example response it begins with `msgbatch_`:

```json
{
  "id": "msgbatch_013Zva2CMHLNnXjNJJKqJ2EF",
  "type": "message_batch"
}
```

The format and length of these IDs may change over time, so a fixed width or a hard-coded pattern could break later. He should keep the `id` exactly as returned, in a variable-length string field, without validating its shape.